`anthropic_beta_claude_tag_slack_channel` can manage a Slack channel that was already set up in Claude Tag, for example one brought in with a Terraform `import` block. Where the channel came from makes no difference on destroy. It is removed from Claude Tag, and its settings, sessions, memory, and other Claude Tag data are deleted beyond recovery. To drop such a channel from Terraform and keep it, use a `removed` block with `destroy = false`. The resource uses the Claude Tag API, which is in beta and available to Claude Enterprise organizations only.